Sofia is writing unit tests for code that handles encryption key records from Anthropic, and her mock data uses IDs like `test123`. A bug that swapped two identifiers slipped through because both mock values looked alike. She wants fixtures that resemble real output.

The code calls the Claude API's Get External Key endpoint, `GET /v1/organizations/external_keys/{external_key_id}`, a beta organization endpoint that returns one external key config (a CMEK key record). Its example response gives her the pattern. The `type` is `"external_key"`, the `id` starts with `ekey_`, and the `user_profile_id` starts with `uprof_`. These three fields from the example show it:

```json
{
  "id": "ekey_01SDCCSbTxrXDpWc1phhtcfK",
  "type": "external_key",
  "user_profile_id": "uprof_01SDCCSbTxrXDpWc1phhtcfK"
}
```

Sofia copies these values into her fixture, where the differing prefixes make a swap between `id` and `user_profile_id` visible.